`/new-sdk-app`, the command in Anthropic's Agent SDK Development Plugin that scaffolds a Claude Agent SDK project, checks its own output once the files exist. For TypeScript it runs type checking, and for Python it runs syntax validation. It then verifies the setup automatically with the verifier agent that matches the language: `agent-sdk-verifier-ts` for a TypeScript project, `agent-sdk-verifier-py` for a Python one.